# Worked Example: Reading the claude-for-legal Diligence Schema for an IP-Heavy Target

Suppose in-house counsel is reviewing the contracts of a software company that their employer plans to buy. They begin with "M&A Diligence — Standard", the default schema in the tabular-review skill of the corporate-legal plugin in Anthropic's claude-for-legal repository.

**Learning the shape.** The YAML opens with `schema:`, which contains a `name` and a `columns` list. Each entry has an `id`, `label`, `type` and `prompt`, the prompt being the question asked of every contract. A `classify` column adds `options`. Three entries show the pattern:

```yaml
    - id: agreement_type
      label: "Agreement Type"
      type: classify
      options: [msa, purchase_order, license_in, license_out, lease, services, supply, distribution, nda, joint_venture, loan, guaranty, employment, other]
      prompt: "What kind of agreement is this?"

    - id: indemnification
      label: "Indemnification"
      type: classify
      options: [none, mutual, target_indemnifies, counterparty_indemnifies, ip_only, third_party_claims_only]
      prompt: "Who indemnifies whom, and for what?"

    - id: ip_ownership
      label: "IP Ownership"
      type: classify
      options: [each_owns_own, target_owns_work_product, counterparty_owns_work_product, joint, license_only, silent]
      prompt: "Who owns intellectual property created or used under the agreement?"
```

**Classifying one contract.** Take a services agreement in which each side indemnifies the other and the counterparty owns the work product. The matching values are `services`, `mutual` and `counterparty_owns_work_product`.

**Extending the schema.** Because the target is tech or IP-heavy, counsel consults the additions that the skill's column reference suggests for that deal type: source code escrow, open source restrictions, data rights, model training rights and API access. Had the target been in healthcare or life sciences, the suggested list would have been BAA presence, regulatory filing obligations, FDA correspondence and clinical trial obligations.